Claude Sonnet 5.5 does not accept `thinking: {type: "disabled"}`. The Claude API returns a 400 that begins `To turn thinking off on this model, send "thinking": {"type": "between_tools"} ...`. The `between_tools` value requires effort `high` or below, no other field inside `thinking`, and no per-message effort change:

```json
{
  "thinking": {"type": "between_tools"},
  "output_config": {"effort": "high"}
}
```

Another option on Claude Sonnet 5.5 is to leave thinking on and choose a lower effort.